**Merging, splitting, rotating: what does PDF Tools support?**

All three. The page organization features of PDF Tools, a Claude marketplace plugin, merge multiple PDFs into one document and split a PDF either by exact page ranges or at regular intervals. They also rotate and reorder pages, or apply a full page plan in one pass. The tool list includes `merge_pdfs`, `split_pdf` and `rotate_pdf_pages`. Organized output is saved as a new file, which keeps the original intact.